**Runbook: gating a build on a multi-process MCP Inspector load test**

This CI job uses the Inspector CLI's `--load-workers` flag to spread a run against an HTTP server over four generator processes. It compares the result with `baseline.json`, a summary saved earlier from the same run with `--format json`.

```bash
mcp-inspector --cli https://example.com/mcp --method tools/call --tool-name search \
  --tool-arg query=mcp --load --load-concurrency 400 --load-rate 4000 \
  --load-duration 60 --load-workers 4 \
  --load-baseline baseline.json --load-max-regression 10%
```

**What is judged.** Workers return their counts, error tallies and latency histograms, and the CLI merges them as if one recorder had seen every call. Thresholds and baselines apply to that merged summary, which carries `"workers": 4`. Offset rate grids keep the calls evenly spaced across processes, and the `{{seq}}` and `{{worker}}` placeholders remain unique. Do not quote latencies from the progress lines, which show the slowest worker's p50 and p99. The final summary's latencies are exact.

**When the job fails.** Exit `10` with `load_regression` means that a figure was worse than the baseline by more than the budget. With `load_worker_failed`, one worker failed outright, and the run took that worker's exit code once the rest had stopped. A worker that stops early makes the CLI stop the others with the same `stoppedEarly` reason. Ctrl+C halts every worker and still prints the merged summary.

**Gating through mcpdo instead.** `mcpdo tools/call --load` runs on a daemon-held connection and accepts these flags apart from `--load-workers`, and it also lacks `--output`. A breached threshold or baseline exits `10` after the summary prints, with the CLI's envelope `code`. Parsers must expect `--format json` to print the bare summary, with no `{ "result": … }` wrapper.